**`send()` with no messages after `pause_turn`**

In the SDK thread helper for Claude API message threads (beta, header `message-threads-2026-08-12`), `send()` can be called with no messages. When the previous response was a `pause_turn` response, that empty call resumes it. The method name depends on the SDK language: Go and C# spell it `Send()`, and Ruby uses `send_message()`. A message thread is a conversation that the server keeps for a short time so that later requests carry only new messages.

In Python, where `thread` is the helper:

```python
thread.send()
```